Documentation is one of the in-scope areas of the Model Context Protocol (MCP) Interceptors Working Group, the group defining interceptors that validate or transform agent context. The scope covers four subjects: interceptor authoring, deployment models (in-process, sidecar, and remote service), chain configuration, and migration guidance from ad-hoc middleware approaches. The group's charter of 2026-04-21 places this material in the MCP specification.